**Q: What does the root-cause-capa skill actually do?**

It investigates why a nonconformance happened and drafts the corrective action paperwork. The root-cause-capa skill is part of the Claude for Manufacturing plugin, in the anthropics/claude-plugins-official GitHub repository. CAPA stands for corrective and preventive action. The skill reads sensor history, inspection measurements, maintenance records and prior tickets onto one verified timeline. It then runs pattern checks in code rather than by eye, and proposes ranked candidate causal chains. Each chain comes with the evidence for it, the evidence against it, and a test that would confirm or kill it. Finally, it drafts the 8D, the corrective action report with sections D1 through D8. The plugin's README describes it as a reference implementation, not actively maintained and provided AS IS.